Hana is adding appointment reminder texts to a salon booking app that uses Zoom Phone. Because sending a text creates something, she goes looking for a write permission.

The Zoom plugin for Claude's granular scopes reference, `granular-scopes.md`, which lists the OAuth permission string for each Zoom API endpoint, shows something else. According to that file, "Post SMS message" uses a read scope, in two forms only:

```
phone:read:sms_message
phone:read:sms_message:admin
```

No `:master` variant is listed for posting. The endpoint "Get SMS by message ID" uses the same `phone:read:sms_message` scope, unsuffixed and as `:admin`, and additionally lists `phone:read:sms_message:master`. Going by this reference, Hana chooses the unsuffixed or `:admin` form, and either one is listed both for posting a message and for fetching one by its ID.